Claude Gateway on Google Cloud, the reference deployment in the `examples/gateway/gcp` directory of the anthropics/claude-code repository, is built from four Google Cloud pieces. It runs on Cloud Run or GKE, and it uses Cloud SQL for PostgreSQL and Secret Manager. Authentication to its upstream, Agent Platform (formerly Vertex AI), is done with service-account auth. The deployment is offered as a working example for users to adapt, and it is not a supported production deployment.